The Claude for Microsoft 365 add-in takes its model list, its OpenTelemetry collector, and a subset of MCP servers from the Enterprise Admin Console, and CORS must be allowed on the collector and on the servers. An admin who wants to change Office apps, features, document access policies, or skills for the add-in goes to one page for them. On claude.ai it's under Organization settings, Products, and it's called Office Agents.